# How to Interrupt a Turn and Read the Receipt (TypeScript Agent SDK)

Calling `interrupt()` can resolve with an *interrupt receipt*, which tells you which user messages were pending when the interrupt arrived.

```typescript
type SDKControlInterruptResponse = {
  still_queued: string[];
  cancelled?: string[];
};
```

**1. Await the call and allow for no receipt.** Receipts come from a CLI that advertises `interrupt_receipt_v1` in `SDKSystemMessage.capabilities`, which takes Claude Code v2.1.205 or later. An earlier CLI replies with an empty success payload, and `interrupt()` resolves to `undefined`.

```typescript
// q is the Query returned by query()
const receipt = await q.interrupt();
if (receipt) {
  console.log("Still pending:", receipt.still_queued);
}
```

**2. Read `still_queued`.** It holds the UUIDs of pending user messages, covering those still in the queue and those Claude Code had already pulled off it for the next turn. If the session's first turn has started, Claude Code goes on to process them after the interrupt unless you cancel them first, and it may merge several into a single turn.

**3. Don't resend what is listed.** A listed message that you leave uncancelled enters the conversation whether or not it receives a response. Sending it again delivers it to Claude twice.

**4. Rely on the receipt, not a later look at the queue.** The receipt is a snapshot from the moment the interrupt is processed. On a clean interrupt it arrives ahead of the interrupted turn's `SDKResultMessage`. After that result, the loop starts the next queued turn at once, so the queue has already moved on.

**5. Skip `cancelled`.** That list belongs to interrupts sent with `cancel_queued`. The `interrupt()` method never sends that field, so its receipts have no `cancelled` list.